**Design note: storing file records from the Claude Compliance API**

Our inventory table is filled from List project attachments, `GET /v1/compliance/apps/projects/{project_id}/attachments`, which lists the files and project documents attached to one project along with their IDs. This note covers rows built from `ProjectFile` objects, the entries that stand for binary files.

**Columns.** We mirror the object's fields: `type` (`"project_file"`), `id` (a string such as `claude_file_abcd`), `created_at` (an RFC 3339 timestamp), `filename`, `md5`, `mime_type` and `size_bytes`.

**Nullable columns.** `md5` and `size_bytes` must allow null, because the API returns null when no value was recorded. `mime_type` is always a string, but `application/octet-stream` is what appears when no type was recorded, so we don't read that value as evidence about the format.

**What the numbers describe.** The lowercase hex MD5, the MIME type and the byte size all refer to the file's preferred downloadable variant. The listing is not the authority for them. Any job that needs a definitive checksum, size or type calls the per-file `/metadata` endpoint.

**Names.** `filename` is normally a display name like `document.pdf`. For a project whose `is_coordinated` is true, it is the file's path from the project's root. The column therefore has to hold paths as well as short names, and we store the project's `is_coordinated` value so that readers of the table know which meaning applies.